**Parallel eval runs without slamming the rate limit**

*I want my Python eval for a Claude app to go faster, but launching every case at once seems reckless. Middle ground?*

Run cases concurrently and bound the number of in-flight requests, with the bound set near your account's rate limit. An `asyncio.Semaphore` is one way to do it:

```python
import asyncio

async def run_all(cases, run_case, limit):
    sem = asyncio.Semaphore(limit)  # set near the account's rate limit

    async def bounded(case):
        async with sem:
            return await run_case(case)

    return await asyncio.gather(*(bounded(c) for c in cases))
```

Here `run_case` is your own coroutine that runs, grades and saves one case. The aim is a full pass in minutes instead of hours, because fast turnaround is what makes iterating on the result practical. Any 429s that still occur need jittered backoff and capped attempts.